**Who tells me the deadline for user profiles if we want to resell zero data retention?**

We offer several Claude models, most of them with standard retention.

**Answer:** Your Anthropic account team does. On certain models, a platform needs ZDR (zero data retention) terms in place before offering end customers ZDR in promptable offerings. Ask the team two things: whether this applies to the models you offer, and by what date you must set up user profiles, the per-customer records that let Anthropic tell end customers' requests apart. Your standard-retention offerings are outside this rule. Offering any model with standard data retention doesn't need the ZDR terms.